Putting Zoom video on screen in a Linux app is manual work: the developer picks Qt, GTK, SDL2 or OpenGL, draws the frames, and for most UIs converts them from YUV to RGB first. The Zoom plugin in Anthropic's knowledge-work-plugins repository explains why. The Linux Video SDK lacks the Canvas API through which the SDK itself renders on Windows and macOS, which leaves one path, the Raw Data Pipe.